**`isLocalDevMcpEnabled` and `allowedPluginMcpServers` in Claude Desktop v3.1623.4**

`isLocalDevMcpEnabled` set to `false`, and `allowedPluginMcpServers`, changed in Claude Desktop v3.1623.4 (2026-10-22) in how they treated local MCP servers from Claude Code's `managed-mcp.json`. A server that used a `${VAR}` variable only in its `env` values now ran. A server with a variable in its command or in its arguments was still stopped.